**Q: My dashboard marks a turn as "no tools" when Claude Code omits the tool-durations header, and it sums the durations to explain the wait between requests. The numbers look off. Why?**

Both assumptions are wrong for `x-claude-code-prev-tool-durations`, the gateway hint header (Claude Code v2.1.273 or later) that reports tool call run times. Compaction calls, side requests, and the first request of a new prompt never carry it, so a missing header doesn't mean the turn ran no tools. The sum is also unreliable as elapsed time. Each duration excludes permission prompts and hooks, and parallel tool calls each report their own time. As a result, the entries don't add up to the gap between requests.